**Q: I just started reading about AI in banking and insurance. Why are finance executives taking it up, according to Anthropic?**

The foreword of Anthropic's guide "Claude for the financial industry" points to three pressures on executives: margins, talent, and regulation. Facing those pressures, it says, executives are embracing AI technology "for faster, better answers." The foreword opens with the broader claim that AI is rapidly transforming financial services. That framing is Anthropic's own, and the guide supports it with a 2026 NVIDIA survey, which found that 61% of financial services firms were using or assessing generative AI.